The Claude Console agent builder displays the equivalent API request while a Claude Managed Agents agent is being configured. As the developer sets the model, system prompt, MCP servers, tools and skills, Console shows the request that corresponds to that configuration. Once satisfied with the result, the developer can copy the request into code. The builder is in beta on every model.